So that IT, Legal, and Finance can say yes, Asana gives every AI agent an identity, scoped permissions, spend limits, and an audit trail. That rationale is the one offered in the Claude Marketplace listing for Asana, an agentic work management platform powered by Claude. The listing's name for this set of four controls is "Built-in governance."